**Porting memo: moving a talkative Claude agent to another cloud or model**

Our agent keeps users informed during long runs of tool calls in two ways. It prints progress updates, meaning `thinking` blocks with text returned under `"display": "updates"`. After several steps in which the user sees nothing, it also sends a turn-scoped system message, an instruction lasting until the next user message, that asks Claude for an update.

**Where progress updates run.** The beta `thinking-display-updates-2026-08-18` has this coverage:

| Platform | Status |
|---|---|
| Claude API | beta |
| Claude Platform on AWS | beta |
| Amazon Bedrock | beta |
| Amazon Bedrock (bedrock-runtime) | beta |
| Claude Models on Google Cloud (Anthropic managed) | beta |
| Claude Models on Google Cloud (Google managed) | beta |
| Microsoft Foundry | beta |

On bedrock-runtime, the request body carries the beta in its `anthropic_beta` array:

```json
{"anthropic_beta": ["thinking-display-updates-2026-08-18"]}
```

**Which models qualify.** In the Fable family, the choices are `claude-fable-5-2`, `claude-fable-5-1` and `claude-fable-5`. Mythos contributes `claude-mythos-5-2` and `claude-mythos-5-1`. Opus is covered by `claude-opus-5-6` and `claude-opus-5-5`, and Sonnet by `claude-sonnet-5-6` and `claude-sonnet-5-5`.

**If the reminder can't come along.** The table describes progress updates, so confirm separately that the target offers turn-scoped system messages; our Python requests send `mid-conversation-system-clear-at-2026-08-21` as their second beta. Where those messages are unavailable, put a request for regular updates in the system prompt instead.